**Q: We already follow the child privacy rules for our tutoring product, which uses Anthropic's API with minors. Is keeping that in our internal records enough?**

Internal records alone don't meet what Anthropic asks for. Its guidelines for organizations serving minors say that compliance with applicable child safety and data privacy regulations, such as the Children's Online Privacy Protection Act (COPPA) in the United States, should be clearly stated in public. The place for that statement is your organization's website or similar public-facing documentation. So in addition to actually complying, which is your organization's responsibility, you should publish a clear statement of that compliance where people outside the company can read it.